Omar owns a six-person landscaping business. He has been thinking about using Claude himself for quotes and scheduling notes, and he may want his office staff on it later. Before committing, he wants a price.

Anthropic's Claude product overview page doesn't give one figure, because the cost depends on the plan. It says Claude plans are available for personal, team and enterprise use, and that they offer varying usage and cost. For Omar, that means his choice begins with who will use Claude: only himself, which points to personal use, or his staff as well, which points to team use. The overview page directs people to the Pricing page to choose the plan that is right for them, so that is where Omar can compare usage and cost before deciding.